**Our sponsor already has its own way of numbering protocols. I believe the clinical-trial-protocol skill keeps that and only falls back on a default otherwise. True?**

True. For the protocol identifier on the title page, Step 2 (Clinical Protocol Foundation) of the clinical-trial-protocol skill in anthropics/healthcare uses the sponsor's format when there is one. Only when the sponsor has no format does it apply this default pattern:

```
PROTO-[InterventionAcronym]-[Indication]-001
```

The identifier part of the title page lists two more items alongside that code. One is the product name or device name. The other is a protocol/amendment number, for which the example given is "Protocol No.: 001-00" for the initial version.